**Where did `Anthropic\Beta\Sessions\Events\ManagedAgentsTextBlock\Type::TEXT` go? And why does `BetaPackages` still get an enum?**

The difference is required versus optional. Anthropic's PHP SDK for Claude API version `2026-10-21` removed the single-case enums behind required properties that can hold just one value, nearly all of them the `type` of a Managed Agents class under `Anthropic\Beta`. Such a property is now a string that defaults to its one value, which is how `type` on `Anthropic\Messages\TextBlockParam` already behaved. On these classes `withType()` takes only the string, so an enum case can't be passed to it.

The `type` of `Anthropic\Beta\Environments\BetaPackages` is an optional property, and optional properties keep their enums. The JSON that the SDK sends and reads is the same as before.